**`provisionUserWithMeetingSafe` (Zoom plugin)**

`provisionUserWithMeetingSafe` is the error recovery example in the "User and Meeting Creation Chain" guide, part of the partner-built Zoom plugin in the anthropics/knowledge-work-plugins GitHub repository. It creates a Zoom user with `createUserAutoActivate` and then schedules a meeting with `createMeetingForUser`. When a user was created and the caught error's message includes the word "meeting", it rolls back by deleting that user. Afterwards it rethrows the original error.

```javascript
async function provisionUserWithMeetingSafe(userInfo, meetingInfo) {
  const accessToken = await getAccessToken();
  let createdUser = null;
  
  try {
    // Step 1: Create user
    createdUser = await createUserAutoActivate(userInfo, accessToken);
    
    // Step 2: Create meeting
    const meeting = await createMeetingForUser(createdUser.id, meetingInfo, accessToken);
    
    return { success: true, user: createdUser, meeting };
    
  } catch (error) {
    // Rollback: Delete user if meeting creation failed
    if (createdUser && error.message.includes('meeting')) {
      console.log(`Rolling back: deleting user ${createdUser.id}`);
      try {
        await deleteUser(createdUser.id, accessToken);
      } catch (deleteError) {
        console.error('Rollback failed:', deleteError.message);
      }
    }
    
    throw error;
  }
}
```